A DevOps engineer reuses an old login script to fetch tokens for Claude Desktop on 3P, the third-party mode of Claude Desktop. Run by hand, the script prints "Fetching token…", a company banner and then the token. He has pointed `inferenceCredentialHelper`, the key naming the executable that prints the inference credential, at that script.

The output breaks the rules for a credential helper. The script must exit with code `0`, and its standard output must hold only one of two things, with no banners, prompts or log lines. The first is the token by itself. The second is JSON that also sends headers with each request:

```json
{"token": "...", "headers": {"Name": "Value"}}
```

His fix is to remove the banner and the progress message from standard output, print just the token or that JSON object, and make sure the script ends with exit code `0`.